"Uploaded file is too large" is the error that Claude shows when someone tries to upload a PDF with more than 1000 pages. PDFs over that length can't be uploaded at all. A document of exactly 1000 pages is still within the page limit, whereas one of 1001 pages or more triggers this message.